**What constrains a request that resumes a Claude turn**

Only certain fields may differ in a request that continues an unfinished turn, and even a change in key order can count as a difference. The resumption token that such a request carries also expires, after which the API returns a 400 error with the code `resumption_token_unusable`. Some stops provide no token at all, which leaves three options: retry an earlier resuming request before its token expires, start again, or ask Claude to continue. These constraints, together with the token's size, make up the request rules and limits of Resumable Messages, a beta feature enabled by the `resumption-2026-10-08` header.